At a small agency, the Claude Code bill jumped, and the owner suspects that a cap on a contractor's usage was removed at some point. The administrator has no notes about it.

A removal like that leaves a trace in the Compliance API activity feed. `GET /v1/compliance/activities` returns a `workspace_member_spend_limit_deleted` activity when a Claude Code spend limit is deleted, whether it was a per-member limit or a workspace default.

```bash
curl -g "https://api.anthropic.com/v1/compliance/activities?activity_types[]=workspace_member_spend_limit_deleted" \
    -H 'anthropic-version: 2026-10-21' \
    -H "Authorization: Bearer $ANTHROPIC_COMPLIANCE_API_KEY"
```

The entries can carry `account_id`, `spend_limit_id` and `workspace_id`, which the administrator uses to look for the contractor's limit in the right workspace. All three are optional and nullable, so a given deletion may not fill in every one. The `actor` field is part of the activity too.